Ads built around an idea such as "founder story" or "social proof" can be located from Claude by searching on the concept itself, which is known as semantic search. The same plugin returns a brand's TikTok ads ordered with proven winners at the top and retrieves real Google Keyword Planner data on whatever topic the user names. These research features belong to AdWhispr Ads.